Trimming old messages a little on each turn makes a Claude API client miss the prompt cache on each turn. Holding the message array byte-identical, and changing it only when a phase of work ends, reduces the damage to one cold miss per change. This is how client-side pruning, the collapse of bulky tool results into one-line extracts, should be run. It applies to models without the preserved-thinking check; on models with the check, the rewrite invalidates later thinking blocks.